Short jobs and unused attachments both count as billed time on the Claude API. A task that finishes in under 5 minutes still falls under a 5-minute minimum, and a request that carries files incurs execution time whether or not the tool runs, since the container receives those files in advance. Both rules come from the time-based billing of the code execution tool, which is in effect when the request leaves out `web_fetch_20260209` and `web_search_20260209` and their later versions.